# Five mistaken beliefs about configuring and launching Claude Managed Agents

In Claude Managed Agents, `agents.create()` stores an agent's configuration, and `sessions.create()` starts a session, optionally seeded with a list called `initial_events`. Each belief below is wrong in a specific way.

**"`model` only takes a string."** It takes either form. A plain ID such as `"claude-opus-5-6"` works, and so does an object with `id`, `speed`, `effort` and `inference_geo`. The object form is how those three settings are configured on the agent.

**"The agent's text fields share one generous limit."** Each has its own. The `system` prompt allows up to 100K characters, `description` stops at 2048, and `name` must fall between 1 and 256.

**"I can slip extra system instructions into the session's seed."** A `system.message` is accepted among a scheduled deployment's `initial_events`, which is where the idea tends to come from. The session create call does not accept it.

**"An outcome takes two calls, and I can queue several."** One call is enough: put a `user.define_outcome` event in `initial_events` instead of creating the session first and sending the event afterward. Only one is allowed in the list, and it needs a `rubric`. Breaking either rule returns 400.

**"The document limit applies per message."** File-sourced `document` content blocks are totaled across all seeded events, and a total above 100 returns 400. Two messages with 60 such blocks each are therefore rejected. Request size is a different check with a different code: a body larger than 32 MB returns 413.